At an architecture studio, Mei filled in the fields under **Tunnel OAuth configuration** for a connector behind an MCP tunnel. She expected those values to get her colleagues connected to the project archive without approving a consent screen, but the automatic sign-ins don't follow what she entered.

Automatic sign-in is Enterprise Managed Auth, which Claude calls auto-connect and offers on Team and Enterprise plans. Claude trades a signed JWT, the identity assertion, for an access token at the authorization server. Auto-connect ignores the values under **Tunnel OAuth configuration**, so editing them has no effect on it.

The tunnel URLs belong in the server's published metadata. Mei first routes the authorization server through the tunnel, then publishes split metadata that contains the tunnel URLs. She writes those URLs in lowercase and with no port. Both `issuer` and `token_endpoint` must use a hostname on the connector's tunnel domain.